**`retrieve`, `update` and `archive` on workspaces (Anthropic TypeScript SDK)**

`client.organization.workspaces.retrieve(workspaceID)` reads a single workspace in the Anthropic TypeScript SDK with GET /v1/organizations/workspaces/{workspace_id}. Next to it, `update(workspaceID, { ...params })` changes the workspace by sending POST to the same path, and `archive(workspaceID)` archives it by sending POST /v1/organizations/workspaces/{workspace_id}/archive. The return type of all three is `Workspace`. No `delete` method appears among the workspace methods.

```
client.organization.workspaces.retrieve(workspaceID) -> Workspace
client.organization.workspaces.update(workspaceID, { ...params }) -> Workspace
client.organization.workspaces.archive(workspaceID) -> Workspace
```